**I heard Anthropic's Bio-Research plugin is just a bundle of database connectors with no analysis features. Is that so?**

No, it contains both. The Bio-Research plugin packages 11 MCP server integrations, which link Claude to data sources and tools, together with 5 skills, which are analysis workflows. The five skills are Single-Cell RNA QC, scvi-tools, Nextflow Pipelines, Instrument Data to Allotrope, and Scientific Problem Selection. All of this comes as a single package for life science researchers, so installing the plugin from the anthropics/knowledge-work-plugins repository gives you the analysis skills as well as the integrations.